**I thought the Anthropic Python client always needs my key typed into the code. Is that right?**

No, passing it is optional. You create the client in the Anthropic Python SDK with `anthropic.Anthropic(...)`, and you can supply the key explicitly through the `api_key` argument:

```python
import anthropic

client = anthropic.Anthropic(api_key="your-api-key")
```

When you leave `api_key` out, the value defaults to `os.environ.get("ANTHROPIC_API_KEY")`. So if the environment variable `ANTHROPIC_API_KEY` already holds your Claude API key, this shorter form works:

```python
client = anthropic.Anthropic()
```

The Claude Cookbook's notebook on Deepgram transcription and interview questions, published April 10, 2024, uses the explicit form with a placeholder that you replace with your own key.